`run_conversation_turn()` is the single-turn helper in `demo_helpers.py`, a Python module that accompanies the Claude Cookbook memory notebook. It works like `run_conversation_loop()`, which calls Claude's API with the memory tool enabled and executes memory operations until Claude stops using tools, with one difference: it returns after one API call. The notebook uses it in Example 3, and it suits cases where you need fine-grained control.

```python
from memory_demo.demo_helpers import run_conversation_turn
```